# Claude Desktop SSH settings after a move to the Enterprise Admin Console

A managed profile or registry policy isn't always the last word on a Claude Desktop device's configuration. When the user signs in to an organization that uses the Enterprise Admin Console and chooses that organization, the device switches to the console's configuration. From then on, six SSH keys from the profile or its bootstrap server have no effect, even if the console leaves them unset: `sshHostAllowlist`, `sshConfigs`, `disableDesktopLocalSessions`, `sshTransport`, `sshClientPath`, and `sshHostSandboxUnavailable`.

Each key has a replacement rule, and a different rule covers the period at each launch before the app has downloaded the console's configuration.

**Allowed hosts (`sshHostAllowlist`).** The console's list governs. If the console shows **Not set**, the list in Claude Code's managed settings on the device governs instead. Before the download, the Claude Code list is the one in force.

**Ready-made connections (`sshConfigs`).** Users get the console's connections plus those in Claude Code's managed settings on the device. The console's share is absent until the download.

**Local Code sessions (`disableDesktopLocalSessions`).** The console's value applies together with the value in Claude Code's managed settings on the device. Before the download, local sessions remain off if the previous download turned them off.

**SSH client (`sshTransport`, `sshClientPath`).** The console's values apply, and a key left unset there takes its default. Before the download nothing is pinned: Windows uses the built-in client, while macOS and Linux use their OpenSSH client, regardless of the console's values.

The allowlist therefore falls back from one place to another, connections and the local-session setting combine two places, and the client keys come only from the console or the default. An administrator who permits the move should enter every SSH setting they depend on in the console as well.